Reusing a certificate profile built for client devices seemed like a shortcut to the engineer at a smart-thermostat company. The profile lists permitted purposes, and acting as a server is not among them.

For MCP tunnels on Claude Platform (research preview), that profile does not fit the server certificate, which the tunnel proxy presents during inner TLS. If the `ExtendedKeyUsage` extension is present, it must include `serverAuth`. A self-issued server certificate must also:

- be signed directly by a CA registered with the tunnel, with no intermediates
- carry an `AuthorityKeyIdentifier` matching that CA's `SubjectKeyIdentifier`
- include a Subject Alternative Name matching `<route>.<tunnel-domain>`
- be within its validity period
- use RSA 2048-bit or larger, or ECDSA P-256 or larger, with a SHA-256 or stronger signature

These rules apply only when issuing through one's own PKI, since the setup component generates compliant certificates automatically.